Over a few weekends, Sergio Chukwu built a tool with Claude that plans crop rotations for his family's vegetable plot, and he thinks other growers would like to see it. He has almost no followers of his own. Anthropic's Claude Community page lets people share projects they have built with Claude so that the projects can be considered for a feature on Claude's social channels or in its marketing. Sharing puts a project up for consideration. Sergio can follow the "Learn more" link on the Claude Community page for details on how to share his planner.